**Q: Reviewing permissions on the Month-End Closer managed-agent template. As I read it, `poster` is the one that can write files, but it never handles vendor documents and has no connectors. Correct?**

Correct on all three points. In the Month-End Closer template in Anthropic's anthropics/financial-services repository, `poster` is the Write-holder, the tier in the three-tier isolation that is given write tools. It has `Read`, `Write` and `Edit`. Its connector list is empty, so it does not have the read-only internal-gl connector that the `rollforward` / Orchestrator tier uses. It also does not touch untrusted documents: supporting invoices and vendor statements go to `ledger-reader`, which has only `Read` and `Grep`.